**Q: How does the hiring screener keep a fancy school or a slick layout from tilting the ranking?**

By removing those signals until the ranking is finished. The hiring-screener skill in Anthropic's small-business plugin gives Claude three steps for avoiding what it calls the prestige proxy, which is letting school name, resume polish or inflated job titles stand in for competence. First, strip names, schools and formatting before scoring. Second, compare the work each candidate describes against the criteria. Third, bring identity back only once the ranking is done. The comparison then rests on what each person did, whether it appeared on a tidy two-page resume or a one-page list.